**Unresolved external symbol "InitSDK" in a Zoom Meeting SDK Windows project**

The build error unresolved external symbol "InitSDK" means that `sdk.lib` is not linked. The Windows reference in the Zoom plugin of Anthropic's knowledge-work-plugins repository gives a fix of two Visual Studio linker settings. First, add the SDK's library folder to Additional Library Directories:

```
$(SolutionDir)SDK\$(PlatformTarget)\lib
```

Second, add the library to Additional Dependencies:

```
sdk.lib
```